A model upgrade is the first option to check in Claude API model selection when a workload runs a model that is a generation or two behind the current one in its tier. In that situation the cheapest lever can be the model string itself. Anthropic's published runs found that the cheapest upgrade was often the new model at a lower effort setting, so that configuration belongs among the candidates. The check comes before any step-down to a cheaper tier, and the saving has to be measured on the workload before it is assumed.